**Q: Budgeting next quarter. How do I kick off a custom training job for Claude myself, and would Claude even act as an assistant without one?**

You can't start one through the Claude API, which does not currently offer fine-tuning (further training of a pretrained model on additional data). If you are interested in exploring that option, ask your Anthropic contact about it.

As for the second half of your question, no training job of yours is needed to turn Claude into an assistant. Claude is not a bare language model: it has already been fine-tuned to be a helpful assistant, so that stage of refinement is complete by the time you send it a request.